**Q: I need a hookify rule that checks two things at once. If I list both, my understanding is that both have to be true before it fires. Correct?**

Correct: all conditions must match for the rule to trigger. Complex rules in the hookify plugin replace the single `pattern` line with a `conditions` list. Each entry has three parts: `field` names what to check, `operator` says how to match, and `pattern` is the pattern or string to match.

```yaml
event: file
conditions:
  - field: file_path
    operator: regex_match
    pattern: \.env$
  - field: new_text
    operator: contains
    pattern: API_KEY
```

With this frontmatter, an edit that satisfies just one of the two entries does not trigger the rule.